Working code that can be executed shows the exact syntax of an SDK for the Claude API. Anthropic ships such code alongside each SDK's source on GitHub. A Go developer, for instance, opens `https://github.com/anthropics/anthropic-sdk-go`, and a PHP developer opens `https://github.com/anthropics/anthropic-sdk-php`. In both cases, and in the Python, TypeScript, Java, Ruby, C# and Rust repositories too, the runnable programs sit in the directory named `examples/`.